Where the agents run, what code they work against and whose controls apply are three points a Claude Marketplace listing answers the same way: all belong to the customer. The work happens in the customer's GitLab environment, on the customer's code and under the customer's controls. This is the claim made in the listing for GitLab, covering everything in its offering of Claude-powered agents.